On a Monday morning, Hana, who looks after a language school's tutoring app, changes the main model in her request template. The template also lists backup models for the server to try when the main one declines. Requests now come back with a 400 error.

One documented cause fits her change. In the Claude API's beta Messages API, the `fallbacks` parameter on `/v1/messages` is an opt-in server-side retry on substitute models when the requested model declines for policy reasons, but some models don't support fallbacks. On those models, passing a list of fallback models returns a 400 error.

If her new model is one of them, Hana can remove the list. The string form, `"fallbacks": "default"`, behaves differently on such a model: the request runs on the requested model alone, so a declined request stays declined.